The Messages API supports Anthropic SDK middleware with all models, and the status is Available on each of these seven platforms:

- Claude API
- Claude Platform on AWS
- Claude Models on Google Cloud (Anthropic managed)
- Claude Models on Google Cloud (Google managed)
- Amazon Bedrock
- Amazon Bedrock (bedrock-runtime)
- Microsoft Foundry

Middleware is the SDK's interceptor hook. It runs your code before the HTTP client sends a request and after the response is received, which suits logging, custom retries and request annotation.